The tools are installed and the licenses are paid, yet an engineering manager keeps hearing that the AI "doesn't get it." Looking over shoulders, he sees one-line requests with no background. He wonders whether the software or the habit is at fault.

According to Anthropic's Claude Code case study, Stripe's biggest challenge with AI coding assistants was educational, not technical. Engineers at first came with unrealistic expectations and treated the assistants as replacements instead of collaborators. Scott MacVicar, who leads Stripe's developer infrastructure team, put it this way: "People think it is a replacement for themselves and then don't quite give it the right amount of context." Stripe responded with an education program that recast the assistants as capable new engineers who need context. MacVicar's team considers this education work as important as the tooling itself.